A comic book publisher's developer wants the slow page-export tool to run in the background, and he has been hunting for a flag to add to its definition.

No such flag is needed. Async tools in Claude Managed Agents (beta, `managed-agents-2026-04-01`) require no change to a custom tool's definition. They are turned on when the session is created. A custom tool in the agent's `tools` list has `"type": "custom"`, a `name`, a `description` and an `input_schema`, which is an object schema with `properties` and `required`. In Python:

```python
from anthropic import Anthropic

client = Anthropic()

agent = client.beta.agents.create(
    name="Export Agent",
    model="claude-opus-5-6",
    tools=[
        {
            "type": "custom",
            "name": "export_issue",
            "description": "Export a comic issue for print",
            "input_schema": {
                "type": "object",
                "properties": {
                    "issue": {"type": "string", "description": "Issue number"},
                },
                "required": ["issue"],
            },
        },
    ],
)
print(agent.id)
```